**"Claude in Amazon Bedrock" and "Claude on Amazon Bedrock": typo, or two different things? It seems to matter for migrating to Claude Platform on AWS.**

They are two separate integrations, and the one you use sets the size of the job.

Claude *in* Amazon Bedrock is `bedrock-mantle`. It serves the Messages API at `/anthropic/v1/messages` on `bedrock-mantle.{region}.api.aws`. Its request bodies already follow the Messages API format, so they need no reshaping.

Claude *on* Amazon Bedrock is `bedrock-runtime`. It offers the InvokeModel and Converse APIs on `bedrock-runtime.{region}.amazonaws.com`. Coming from there, you rewrite both request and response shapes into the Messages API format.

To identify yours, look at the hostname your code calls. Either way, the base URL, SigV4 service name and model IDs change, and you add the `anthropic-workspace-id` header.